Before a rollout to Windows laptops, Macs and a few Linux workstations, endpoint engineer Fatima wants a checklist. She plans to have the operating system, rather than a browser, handle Microsoft Entra sign-in for an internal MCP server in Claude Desktop on 3P.

That means `oauth.authFlow` set to `broker` (the OS identity broker) in the server's `managedMcpServers` entry. It requires:

- `tenantId`, `clientId` and `scope` in the `oauth` object
- an Entra-registered device
- Company Portal on macOS
- the broker redirect URIs listed in the app registration

```json
"oauth": {
  "mode": "byo",
  "clientId": "<client-id>",
  "tenantId": "<tenant-id>",
  "scope": "api://<app-id>/<scope>",
  "authFlow": "broker"
}
```

The broker works only with commercial and GCC tenants; for other tenants, `tenantId` is not set. Fatima's Linux users will still see a browser, because sign-in uses the system browser wherever the broker is not available.